An empty `content` array in a remote session transcript from Anthropic's Compliance API can mean nothing was there or that something was held back. Content that failed decryption or was larger than the server's per-event size bound comes back empty with `content_unavailable` set to true. The same flag marks a non-message entry that stands in for stored records the endpoint leaves out. In sessions returned as the messages of the user's chat, it additionally marks messages with withheld text and entries that represent withheld tool calls.